Two kinds of failed communication with Anthropic are counted by the autoscaling orchestrator in Claude Code self-hosted environments (public beta, Team and Enterprise plans), each split into `transport`, `timeout`, `5xx`, `429` and `4xx` by the `error_kind` label. When reporting a spawn failure itself fails, the count goes to `claude_code_self_hosted_orchestrator_nack_errors_total`, available from Claude Code v2.1.348. When a PollSpawnHints poll fails, it goes to `claude_code_self_hosted_orchestrator_poll_errors_total`, whose five series are present as soon as the process starts. Any nonzero five-minute rate of poll errors warrants an alert:

```
rate(claude_code_self_hosted_orchestrator_poll_errors_total[5m]) > 0
```